**Five Claude models that strip earlier thinking by default**

Claude Haiku 4.5, Claude Sonnet 4.5, Claude Opus 4.1, Claude Opus 4 and Claude Sonnet 4 share one default for thinking blocks, which hold the model's reasoning: they retain only those from the turn in progress. The last four count only on platforms that still serve them. With any of the five, sending a user message that isn't a tool result strips the older blocks, and prompt cache hits on messages are lost from the first thinking block forward. A developer can override the default with thinking block clearing.